Making job requirements less intimidating without losing accuracy can come down to one phrase. Where possible, a required qualification should be introduced with "experience with" rather than "expertise in". Claude receives this advice from Anthropic's Small Business plugin, where it appears among the rules for required qualifications in the Job Post Structure Guide of the job-post-builder skill.